Airfield Directory is a Claude marketplace plugin for general aviation pilots, and route planning across regions is among its listed functions. The listing names four criteria for what it calls "smart filtering": IFR capability, fuel type, runway length and community ratings. IFR is the abbreviation for instrument flight rules.